**Which tool does the Apollo plugin's `/apollo:prospect` call to find companies, and how many per page?**

The company search uses `mcp__claude_ai_Apollo_MCP__apollo_mixed_companies_search`, a tool from the Apollo MCP Server, with `per_page` set to 25. Three filters drawn from your ideal customer description go into the call: `q_organization_keyword_tags` carries the industry or vertical, `organization_num_employees_ranges` carries the company size, and `organization_locations` carries the geography. This is the second step of the skill, coming right after it parses your description and before it enriches the top companies from the results.